`inferenceVertexWorkforceOidc` is an object key in Claude Desktop on 3P, labeled "Workforce Identity IdP (OIDC)" and available since version 1.10628.0. It describes the organization's OpenID Connect identity provider. Users sign in there, and the app then exchanges their ID token at GCP STS (Security Token Service). Of its nine attributes, only `clientId` is marked required: a string holding the OAuth client ID of the desktop app registration at the provider, a public client using PKCE. The key is consent-required when a bootstrap server delivers it.